**One click changed the page title and started a download. Do I send two state blocks, and can my bash results carry one too?**

Send one block, and only on browser results. For the Claude API's browser use tool (`browser_toolset_20260801`), a member result may hold at most one `browser_state` block, the structure that reports tabs and state changes. Put the new title in its `tabs` list and the `download_started` entry in its `state_changes`.

A `browser_state` block on a result that doesn't answer a browser member call, such as a bash tool result, is rejected. Within member results, `content` accepts only three block types: `text`, `image` and `browser_state`. A second state block, a misplaced one, or any other block type returns `invalid_request_error` before Claude runs.